# Code review: choosing a `name` for a Claude Code marketplace

A pull request introduces a plugin marketplace, a catalog that Claude Code installs plugins from. Both revisions show only the `name` field of `marketplace.json`.

**Revision 1**

```json
{ "name": "_internal" }
```

*Reviewer:* This value becomes the part after `@` in a plugin id such as `my-plugin@my-marketplace`. Both halves of an id are limited to a-z, A-Z, digits, `.`, `_` and `-`, and each half has to begin with a letter or digit. The leading underscore breaks that rule. Claude Code will refuse the add, register nothing, and print `Cannot add marketplace "_internal": Claude Code cannot install plugins from a marketplace with this name`.

*Author:* The add reported success on my laptop.

*Reviewer:* Check your version. Before v2.1.295, Claude Code reported adding `_internal` as successful.

**Revision 2**

```json
{ "name": "constructor" }
```

*Reviewer:* The characters are valid now, but the name is reserved. Claude Code reserves the member names that every JavaScript object has, including `constructor`, `toString` and `valueOf`. The add is refused, nothing is registered, and the message is `Cannot add marketplace "constructor": Claude Code reserves this name and cannot register a marketplace under it`. Before v2.1.296, the same add failed with an internal error in place of that message.

A settings file offers no way around it. When a marketplace with a reserved name is declared under `extraKnownMarketplaces`, Claude Code's attempt to add it at startup fails the same way, and the message shows on the **Errors** tab of the `/plugin` panel.

Please change `name` to something like `internal-tools` and add the marketplace again. For either error, people who don't own the marketplace have to ask the owner for the rename.